Halfway through a long onboarding guide, a technical writer finds his laptop screen cramped. He likes having Claude nearby, but he needs real editing room and doubts that a cut-down view of his document would be enough.

Anthropic's November 10, 2026 update to Claude's interactive connectors addresses this. Where a connector supports it, the whole tool opens next to the conversation, and the user can work in it directly. When the writer needs room, he can hide the chat or go full screen.

What opens is also more than a glimpse of the document. For tools like Confluence or Notion, the user gets the full editor, signed into their own account, rather than a limited preview. If the guide lives in Confluence or Notion, the writer edits it inside Claude with that full editor.